To learn what a planned practice means for the privacy policy, a user supplies a description of it and gets the practice compared with the current policy, along with suggested updates. That is direct query mode. To review everything produced since the previous sweep, the user passes no argument or passes `--sweep`, or a schedule triggers the run, and each of those outputs is compared with the current policy. That is sweep mode. Both belong to the policy-monitor skill, invoked as shown here, in the privacy-legal plugin of Anthropic's claude-for-legal repository.

```
/privacy-legal:policy-monitor
```